**What's the request to create a Claude Code self-hosted environment from a script, and what comes back?**

POST a name to the pools endpoint, using a claude.ai OAuth access token from an Owner account as `$ADMIN_TOKEN`. The `-H @-` form needs curl 7.55 or later.

```bash
create=$(curl -fsS -X POST -H @- \
  -H "anthropic-beta: ccr-byoc-2025-07-29" -H "anthropic-version: 2023-06-01" \
  -H "content-type: application/json" \
  -d '{"name":"ci-test-environment"}' \
  https://api.anthropic.com/v1/code/runners/self-hosted/pools \
  <<<"Authorization: Bearer $ADMIN_TOKEN")
ENVIRONMENT_ID=$(jq -er .pool.pool_id <<<"$create")
ENVIRONMENT_SECRET=$(jq -er .pool_secret <<<"$create")
```

The environment ID is at `.pool.pool_id` and the secret at `.pool_secret`. That secret is a long-lived credential that can register runners into the environment, so capture the response without echoing it, store the secret as a masked CI secret, and print only the ID. Self-hosted environments are in public beta on Team and Enterprise plans.